Preparing a lab for his statistics students, a teacher wants three changes to a Jupyter notebook: a heading at the very top, a rewritten exercise cell, and an outdated scratch cell gone. Claude Code's NotebookEdit tool has an edit mode for each job.

For the exercise, `replace` overwrites the source of the target cell, and it is the mode used by default. For the scratch cell, `delete` removes the target cell. For the heading, `insert` adds a new cell after the target, and it needs `cell_type` set to either `code` or `markdown`. The heading calls for `markdown`. Targets are identified by `cell_id`, and when an `insert` carries no `cell_id`, the new cell lands at the start of the notebook, which is exactly where the teacher wants his heading.